A buyer about to open a sourcing action should know how contested the finding against the supplier was. Leading narrowly among three near-equal candidate causes and being clearly ahead of the rest are two different claims, even when both end in the same determination. The claude-for-manufacturing plugin preserves that distinction in its supplier-caused flag contract, which `root-cause-capa` emits and `supplier-quote-request` consumes. The other candidate causes, together with their standing, must travel in the required field `competing_candidates`.